The launch-your-agent skill sets an order for scheduled work on Claude Managed Agents. Everything runs as ad-hoc sessions first, and the scheduled deployment is created last, once a session has passed the rubric, the list of criteria that the Outcome grader checks. The skill records the cron line and timezone verbatim in the build sheet, its record of configuration decisions. It warns about the 1–3am DST (daylight saving time) window only if the founder picks a time inside it.